The current Claude Science opens in a chat in Claude, on web, desktop, or mobile. The old Claude Science desktop app, which has closed, had its own entry points: a user launched the separate Claude Science app or ran the `claude-science` command. Since both versions show the same name on screen, the place where it opens helps identify which is which.